**"Retrieval-augmented generation using Pinecone": querying the index**

"Retrieval-augmented generation using Pinecone" is a Python recipe in the Claude Cookbook, published February 18, 2024 and written for the older claude-2.1 model. After it fills a Pinecone vector index with embedded Amazon product descriptions, it queries that index in two moves. It first turns a natural language question into an embedding (a numeric vector) with Voyage AI, then searches the index with that vector. The matches are product descriptions that are semantically similar to the question.

```python
question_embed = vo.embed([USER_QUESTION], model="voyage-2", input_type="query")
results = index.query(vector=question_embed.embeddings, top_k=5, include_metadata=True)
```

Here `vo` is the Voyage client and `index` is the Pinecone index.